**Q: Is there one place to set permissions for all the built-in tools in a Claude Managed Agents agent, or do I repeat the setting per tool?**

There is one place. The `agent_toolset_20260401` entry in the agent's `tools` list has a `default_config` key for toolset-wide settings. Passed to `client.beta.agents.create` in Python, the entry looks like this:

```python
{
    "type": "agent_toolset_20260401",
    "default_config": {"enabled": True, "permission_policy": {"type": "auto"}},
    "configs": [
        {"name": "web_fetch", "enabled": False},
        {"name": "web_search", "enabled": False},
    ],
}
```

Here `default_config` enables the toolset and applies the `auto` policy, and `configs` switches off two named tools. Plan for a consequence of `auto`: a tool call can pause until you approve it, so your event-streaming loop must answer those pauses. For unattended runs the answer is `deny`, and approving everything with `allow` is never appropriate.